**Worked Example: A Claude Pro User Looks Up Dictation and Training Questions**

Mira subscribes to Claude Pro and often uses dictation, a feature of the Claude mobile apps. She has a handful of questions about her data and opens the Consumers collection of the Anthropic Privacy Center (privacy.claude.com), which serves the Claude Free, Pro and Max plans.

Her first question is about dictation itself. The article "What personal data is collected when using dictation on the Claude mobile apps?" matches it exactly. Location comes up next, and the collection answers that under "Does Claude use my location?"

From there she turns to what happens to data afterward. For the storage period she opens "How long do you store my data?" On training, two articles apply. "Is my data used for model training?" speaks to her own data, and "How Do You Use Personal Data in Model Training?" describes how Anthropic uses personal data in training.

Mira then wonders whether she has any control here. Users on Free, Pro and Max have model improvement privacy settings that they can change, and "How do I change my model improvement privacy settings?" is the article that shows how.

Finally, she notices the name Clio in the article list. Clio analyzes usage patterns while protecting user data, and the collection has an article explaining how it does so. She reads it together with "How does Anthropic protect the personal data of Claude users?", which covers Anthropic's protection of personal data for people who use Claude.